**Q: A widget Claude built for my iPhone is showing something I want to flag. Is there a report option?**

Yes, it's called "Report content." First open the widget, which you can do in two ways: find it in Artifacts in the Claude app, or tap it on the Home Screen somewhere outside its buttons. With the widget open, tap "···" and then "Report content."

These steps are for the custom Home Screen widgets you ask Claude to make in a chat in Claude for iOS. That feature is in beta on the Pro, Max, and Ultra plans, and it's separate from the Claude widget that starts a new chat, dictation, or a photo.